While labeling the addresses where Anthropic notifies a museum audio-guide app, a developer wonders where those records are kept and whether the encryption key that the company already manages covers them.

The records are organization webhook endpoints, a beta feature of the Claude API that is managed with the Admin API under `/v1/organizations/webhooks`. Anthropic stores them in the organization's default workspace, so the encryption setting of that workspace is the one that matters. If the default workspace uses a customer-managed encryption key, Anthropic encrypts three values of an endpoint with it: the `name`, the `description`, and the signing secret that verifies deliveries. Other fields, such as `url`, aren't encrypted with the customer's key.

An endpoint created before the key took effect is an exception. Each of its values stays under Anthropic's key until a later request encrypts it.